**Stopping Claude Desktop's prompts for unknown host keys**

Administrators who don't want users deciding on unknown host keys in Claude Desktop take two steps for the OpenSSH client. They place host keys in the client's system-wide `known_hosts` (for example `/etc/ssh/ssh_known_hosts`) or distribute a host certificate authority. Then they edit the system-wide configuration, for example `/etc/ssh/ssh_config`, knowing that it also affects uses such as `git` over SSH. The control isn't absolute: users can override it, and keys in their personal `known_hosts` are still accepted. The setting to add is `StrictHostKeyChecking yes`:

```
Host *
    StrictHostKeyChecking yes
```